**I'm iterating on a Claude Code plugin and reloading constantly. Does each reload drop the connection to my plugin's MCP servers?**

Only for servers you actually touched. When you run `/reload-plugins` in a Claude Code session and the reload applies, each MCP server from the plugin is handled according to what happened to its configuration. One whose configuration is the same as before keeps the connection it already has. One whose configuration you edited reconnects. One you deleted from the plugin disconnects.

For example, if you change only a skill and leave the `db` entry in `.mcp.json` alone, `db` stays connected through the reload. Edit that entry's `args`, reload, and `db` reconnects.